Nine out of ten users favored the responses written by Claude in a blind comparison reported in an Anthropic customer case study. The participants were early testers of a product that handles Instagram content and messages for creators, and the company was testing several model providers. That company was ChatPlace, which chose Claude and built its platform on Claude Opus 4.7, Claude Sonnet 4.6 and Claude Haiku 4.5.